Anthropic's Enterprise AI Transformation Guide advises organizations to benchmark their AI maturity against the rest of their market. It suggests three ways to do so: partnering with industry groups, consulting analyst reports, or engaging peer networks. According to the guide, knowing that a company is outpacing competitors in adoption velocity or in ROI (return on investment) per use case validates its strategy and identifies areas needing acceleration.